A small game studio has an agent on the Claude API building an inventory system over many sessions. Each session records its progress differently: one leaves a diary, another a bullet list, and a third leaves nothing about the setup script. Lena, the lead programmer, keeps pasting a recap into the first prompt.

Her project suits the initializer-session pattern for Claude's memory tool (`memory_20250818`), the tool that gives an agent a persistent `/memories` directory. Before any substantive work, Lena runs one dedicated first session whose only job is to create memory artifacts:

- a progress log
- a feature checklist
- references to any setup scripts

Every later session opens by reading those artifacts to recover its state. Because `/memories` is pre-seeded, the sessions share one consistent structure to work within, and none of them has to invent its own organization.